A developer at an events agency already streams ordinary meetings to a captioning server. Now a client is running a webinar, and she goes looking for a webinar-specific identifier to put in the signed message.

She won't need one. In Zoom RTMS, webinars use `meeting_uuid`, the same field as meetings, and not `webinar_uuid`; the RTMS connection architecture guide in the partner-built Zoom plugin (anthropics/knowledge-work-plugins) marks this as important. Only Video SDK sessions differ, using `session_id`. The ID is the middle element of the comma-joined message signed with HMAC-SHA256 for the handshakes. To cover meetings, webinars and Video SDK sessions with one piece of code, the guide shows a generic approach that takes whichever ID the webhook payload contains:

```javascript
const idValue = payload.meeting_uuid || payload.session_id;
const message = `${clientId},${idValue},${streamId}`;
```